A customer receiving a proposal never sees the risks that Claude flagged for the business owner, because the whole review above the attachment is meant for the owner only. Those risks are to be stated honestly and held apart from the customer document: "Softening it to be encouraging removes the only reason it exists." The rule covers the section headed "Worth knowing before you send" in the proposal-builder skill's output template, part of Anthropic's Small Business plugin.